**Keeping a long-running agent's context focused**

A long-running agent that loads every piece of relevant information at the start can overwhelm its context window, the finite span of tokens that the model works with on each turn. The alternative is to write findings to storage as they come up and fetch them only at the moment they are needed, so the window holds what matters for the current step. This approach is called just-in-time context retrieval, and on the Claude API its key building block is the memory tool, `memory_20250818`.